**The Trigger row of a scheduled task's edit dialog**

The **Trigger** row in the edit dialog controls what starts a Claude Code cloud scheduled task (research preview): the task begins whenever one of its triggers matches. Triggers can be added or removed there at any time. Once a task has two or more, each shows a trash icon. For a schedule or GitHub event trigger, click that icon and then **Save changes**. An API trigger is the exception, because you remove it by deleting its token instead.